A self-hosted Claude Managed Agents server enforces a size ceiling on what Model Context Protocol (MCP) servers send back to it. MCP servers give agents tools for working in other systems, such as an issue tracker, and the self-hosted server connects to them from inside your network. Any response from one of those MCP servers that is larger than 8 MiB is refused.